With the Rate Limits API, administrators can query rate limits programmatically on Claude Platform. It covers the limits configured at two levels: the organization as a whole and its workspaces. Anthropic released this API on April 24, 2026, describing its function as querying the configured limits and naming administrators as its users.